**I'm writing the parser for my Claude batch output. I believe the results get streamed as a JSONL file. Do I have that right, and what's the path?**

You do. The Claude API's Retrieve Message Batch results endpoint streams the results of a Message Batch as a `.jsonl` file. It is a GET request to the batch's path with `/results` on the end:

```
GET /v1/messages/batches/{message_batch_id}/results
```

Substitute your batch's ID for `{message_batch_id}`. Without the `/results` suffix, the path points to the Retrieve a Message Batch endpoint, which is the one used to poll for completion.